Deprecation of a Claude model is the signal to migrate. A deprecated model still functions, but Anthropic assigns it a retirement date, and requests fail once it is retired. All usage should move to the recommended replacement, or to another active model, before that date. Anthropic advises updating code as soon as possible and testing the application thoroughly with the new model well before retirement, which helps measure how the replacement performs on the application's own tasks.